**The `hotkey` prop of a Claude Code mod's `Button`**

`hotkey` assigns one key that presses a `Button` drawn by a Claude Code mod, a plugin that adds its own interface. The value is one digit or one lowercase letter. This JavaScript belongs in a `ui.render` hook, with `Button` taken from `$.ui.resolve(e)`:

```javascript
Button({
  label: 'Add one',
  hotkey: 'a',
  onPress: async () => {
    count = count + 1
    $.ui.invalidate('ui.render')
  },
})
```

The VS Code extension ignores hotkeys. Users there click a button or press Enter on it.